**Where should the line go between corrections Claude Opus 5 tells the user about and ones it just fixes?**

Draw it at consequences for the user. Claude Opus 5 narrates corrections to its earlier statements more than prior models do, which can be unwelcome in a user-facing product. This prompt limits the narration to corrections that matter:

```text
Only correct an earlier statement when the error would change the user's code, conclusions, or decisions. State corrections plainly and briefly, then continue the task. For slips that change nothing for the user, make the fix and move on without noting it.
```

An error that affects the user's code, conclusions, or decisions gets a short, plain correction. Any other slip is still fixed, only without comment.